`ANTHROPIC_API_KEY`, when set in the container environment of the computer-use-demo from Anthropic's claude-quickstarts repository, pre-fills the API key in the Streamlit sidebar. This matters because the sidebar requires a non-empty key for the Anthropic provider before it renders the chat. The demo's `verify` skill lists the requirement among its gotchas and passes the variable to `docker run` with this flag:

```sh
-e ANTHROPIC_API_KEY=$ANTHROPIC_API_KEY
```